A repository administrator notices that his team relies on one line in their Slack requests to Claude: "check with me before merging." He asks whether that sentence is enough to guarantee that a person sees every merge.

It isn't. In Claude Tag (Claude in Slack), instructions about which decisions to bring back steer Claude, but they don't restrict it from deciding on its own. Anything typed to Claude goes into its working context, where it can be forgotten or overridden. A decision that must come back to a person needs an enforced control as well, one that sits outside the conversation.

For merges, that control is branch protection. The team keeps the sentence in its tasks, since it tells Claude what they want, and the administrator sets up branch protection so that the rule is enforced by the repository.